A sales analyst, Kwame, gives Claude Cowork a long report to build and then keeps getting pulled back to confirm each new tool and site. He wants to get on with other work, yet he still wants Claude to stop and check with him if something seems risky.

**Automatically approve** is the approval mode for this. With it, Claude runs on its own and pauses to ask if anything looks unsafe. Where Chat and Cowork are separate options, Kwame picks it below the message box, and the picker then reads **Auto**. The mode also applies to his connectors, so he can set tool permissions to choose what Claude can use in each one. On Team and Enterprise plans it appears unless it's off for the organization, and it is grayed out if the selected model can't use it.